**Text or binary: choosing the content field of an embedded resource**

Whether embedded content is text or binary decides which field a Claude Agent SDK custom tool handler fills. Text belongs in `resource.text`, while binary data is base64-encoded into `resource.blob`, and a single block must not carry both. A Python handler that sends binary data this way loses it, because the Python SDK removes binary resources from the result and logs a warning; `blob` is TypeScript only. Either form is a block of `type: "resource"` that also has a `uri` in any scheme and, optionally, a `mimeType`.

```typescript
return {
  content: [
    {
      type: "resource",
      resource: {
        uri: "file:///tmp/report.md",
        mimeType: "text/markdown",
        text: "# Report\n..."
      }
    }
  ]
};
```